**What a Claude admin needs to learn from staff before drafting a policy**

Current use, wished-for use and data are the three things a nonprofit's Claude admin asks staff about ahead of writing an AI use policy. One question covers the work people already do with AI, if any. Another invites them to say what they'd use it for if they knew it was OK, and the last asks which type of data they want to bring. Staff may add further comments in an optional open field. Together these make up the anonymous three-question staff check-in, used on Claude Team and Enterprise plans.